ARM64 deployments of a Zoom Meeting SDK Windows app follow two steps in the Zoom plugin's deployment guide, part of Anthropic's knowledge-work-plugins repository. The `bin/aomhost` directory is removed first, and then eight Microsoft Visual C++ runtime DLLs are copied. The eight files are these:

```
msvcp140.dll
msvcp140_1.dll
msvcp140_2.dll
msvcp140_atomic_wait.dll
msvcp140_codecvt_ids.dll
vccorlib140.dll
vcruntime140.dll
concrt140.dll
```